**The API-calling code and the browser's container**

The API-calling code in a Claude browser agent holds two sensitive things, your API key and the conversation, so run it outside the container that hosts the browser. The beta browser toolset lives in that code's process, whether the tool runner invokes it or `tool_result` does (`toolResult` in the TypeScript SDK, `tool_result` in Python). As a result, the toolset and the browser see different filesystems, and the rules for remote browsers apply.